Diego writes software for a chain of bicycle repair shops. He already has a container set up for his agent's memories on Amazon Bedrock. Now he wants to add an entry about the shops' preferred parts supplier and then check everything the container holds.

The beta Memory Stores API of Claude Managed Agents for Amazon Bedrock calls the container a memory store and each entry a memory. Memories live under their store's path, in a collection named `memories`. POST on that path creates a memory, and GET on the same path lists the store's memories:

```
POST /anthropic/v1/memory_stores/{memory_store_id}/memories
GET  /anthropic/v1/memory_stores/{memory_store_id}/memories
```

Diego substitutes his store's ID for `{memory_store_id}`, sends the POST to create the supplier memory, and follows with the GET to review the list. Neither path includes a memory ID.